`agent.id` is the value to store after creating an agent in Claude Managed Agents. Agents are persistent, so one creation serves every later session, and each `sessions.create` call receives the saved ID. In production the `agents.create` call is part of setup and stays out of the request path. With the Python SDK, the per-request code reduces to this, where `stored_agent_id` and `stored_environment_id` were saved earlier:

```python
session = client.beta.sessions.create(
    agent=stored_agent_id,
    environment_id=stored_environment_id,
    async_tools={"type": "enabled"},
)
```